**sql-queries: Snowflake performance tips**

The sql-queries skill of Anthropic's Data Analyst plugin (anthropics/knowledge-work-plugins) offers five tips for Snowflake performance. Large tables should use clustering keys, not traditional indexes, and queries should filter on the clustering key columns for partition pruning. The warehouse size should fit the complexity of the query. Staging or temporary data belongs in transient tables. To avoid re-running an expensive query, the skill points to this expression:

```sql
RESULT_SCAN(LAST_QUERY_ID())
```